**Is there a single kubectl query that maps sandboxes to sessions with timestamps? I need to spot the ones newer than my self-hosted Claude Managed Agents backup.**

Query `sandboxclaims` with custom columns, placing the environment's namespace after `-n`:

```bash
kubectl -n cma get sandboxclaims -o 'custom-columns=NAME:.metadata.name,SESSION:.metadata.labels.anthropic\.com/session-id,SANDBOX:.status.sandbox.name,CREATED:.metadata.creationTimestamp'
```

`SESSION` comes from the `anthropic.com/session-id` label, and `CREATED` gives the creation time. The `SANDBOX` column holds the name that you use when copying the `/workspace` files.

Google Kubernetes Engine (GKE) differs in two ways: replace `sandboxclaims` with `sandboxes` in the command, and read the sandbox name from the `NAME` column instead.